**When only the system prompt is read from the cache**

A Claude Messages API request whose `usage` shows the system prompt read from the prompt cache but the message history written again has a measured cause. Anthropic saw this pattern in October 2026: out of 101,000 tokens, 81,000 were rewritten and only the 20,000-token system prompt, which had its own breakpoint, was read. It happened when Claude Opus 5.5 and Claude Haiku 5.5 were switched to `high`, and when Claude Fable 5.1 and Claude Sonnet 5.5 were switched to `low`. The trigger was a mid-conversation change to top-level effort.